**`betaAgentToolset20260401(ctx)` (Anthropic TypeScript SDK)**

`betaAgentToolset20260401(ctx)` returns the standard `agent_toolset_20260401` set of tools: `bash`, `read`, `write`, `edit`, `glob` and `grep`. It lives in the Node-only module `@anthropic-ai/sdk/tools/agent-toolset/node`. Each tool is a `BetaRunnableTool` object, the same shape that `client.beta.messages.toolRunner` accepts. The toolset executes shell and file operations directly on the host, so run it inside a container or another isolation boundary that you control.

```ts
import { betaAgentToolset20260401 } from '@anthropic-ai/sdk/tools/agent-toolset/node';

const tools = betaAgentToolset20260401(ctx);
```